On a shared-calendar product, the "delete this workspace" button sends owners back through Claude login with `prompt=login` and a short `max_age`. Testers report that Claude never asks them to log in again.

That is the expected behavior. When signing in with Claude (beta), neither `prompt=login` nor `max_age` makes the person sign in to Claude again, so those parameters can't act as a re-authentication step. The app can instead find out when the person last signed in by reading the `auth_time` claim from the ID token, which it receives when `scope` includes `openid`. The calendar product can compare `auth_time` with its own freshness limit, and when the last sign-in is too old, block the deletion or require a confirmation step of its own.